**Self-check quiz: Admin API and Claude Enterprise Analytics API on version `2026-10-21`**

**1. A script lists RBAC roles and prints `name`. What should it print now?**
`display_name`. Responses in Claude API version `2026-10-21` no longer include the old names of renamed fields.

**2. Which fields replace `roles` on RBAC groups and `group_id` on RBAC group members?**
`role_ids` and `rbac_group_id`.

**3. A request lists workspace rate limits with the `group_type` query parameter, then reads `group_type` from each result. Which half breaks?**
The read. On organization and workspace rate limits, the response value is now at `group.type`. The `group_type` query parameter on the rate-limit list endpoints is unchanged.

**4. True or false: the API key list endpoint now filters by `scope`.**
False. The filter is still `workspace_id`. The response field of that name is what was replaced by `scope`, whose values differ from the old ones.

**5. Old code treated a `null` `workspace_id` on an API key as the Default Workspace. What replaces that test?**
A comparison of the key's `scope.workspace_id` with the Default Workspace's ID.

**6. How do you obtain that ID?**
Call List Workspaces with `include_default=true` and pick the workspace named `"Default"`.

**7. A per-user cost report from the Claude Enterprise Analytics API is joined to a staff list by email. Which path holds the address?**
`actor.email_address`, formerly `actor.email`. Per-user usage reports changed the same way.

**8. Where are activity summaries found in the Analytics API response?**
Under `data`. The earlier key, `summaries`, is no longer returned.